Turns can fail on self-hosted Claude Managed Agents if you ask the server to preserve a model's earlier thinking through a gateway that drops what the feature depends on. For a model gateway configured with `format: anthropic-messages`, verify that both `anthropic-beta` (a header) and `thinking.block_binding` (a request field) are forwarded. Only once that check passes should `inference.thinking_binding` be changed to `true` in the server's settings file.